**Q: I'm new to the Claude API and watching every dollar. Why wouldn't I just put my whole agent on Haiku?**

You can if Haiku clears your quality bar, but in one published test it didn't. The Claude Cookbook notebook "Cost Optimization on the Claude API" (August 9, 2026) compared models on an insurance-claims agent scored against 10 eval claims. With prompt caching on, Haiku was the cheapest configuration in that sweep, at $0.0200 and $0.0189 per task, or $200 and $189 per 10,000 tasks.

It passed only 7/10 claims in one trial and 4/10 in the other, short of the 10/10 bar. Cached Sonnet at medium effort reached 10/10 at about $0.05 per task. These are results from one saved run on one workload, so yours may differ.